A support analyst at a university has been handed one identifier in a ticket and asked to look up the team it refers to. She wants information on that one entry and has no use for a listing of the rest.

In the Claude Compliance API, the matching operation is Get Compliance Group. It retrieves a single group, and the group is chosen by putting its identifier, `group_id`, directly in the URL path:

```
GET /v1/compliance/groups/{group_id}
```

The braces mark a placeholder. She replaces `{group_id}` with the value from the ticket and sends a GET request to the resulting path. This differs from `GET /v1/compliance/groups`, which is the List Compliance Groups endpoint and takes no identifier in its path, and from the path ending in `/members`, which lists who belongs to the group.